**Collaborative whiteboard sample**

The collaborative whiteboard sample in the Zoom plugin's In-Meeting Apps guide (Anthropic's `knowledge-work-plugins` repository) syncs an HTML canvas in real time. While the user is drawing, each `mousemove` event becomes a stroke object with `from` and `to` coordinates, a `color` and a `width`. The stroke is drawn locally and then broadcast to others. Strokes arriving from remote participants go through the same `drawStroke` function.

```javascript
const stroke = {
  from: { x: lastX, y: lastY },
  to: { x: e.offsetX, y: e.offsetY },
  color: currentColor,
  width: currentWidth
};

drawStroke(stroke);
broadcastStroke(stroke);  // Sync with others
```